**`--eval-dir`, `--json`, and `--no-publish` in `claude plugin eval`**

`--eval-dir <dir>` names the directory below the plugin where `claude plugin eval` finds cases; the default is the manifest's `experimental.evals`, else `evals`. `--json [path]` prints the result document to stdout, or writes it to a `.json` path when you give one. `--no-publish` keeps the HTML report local. Place any target before `--json`. The command requires Claude Code v2.1.269 or later.

```bash
claude plugin eval formatter --json results.json --no-publish
```